How long can a homework-feedback tool stay untouched? A school district's developer needs an answer, because teachers dislike changes in the middle of the year and the tool's prompts were tuned on Claude Fable 5.1.

Anthropic's retirement commitment for the model gives the safe window. Claude Fable 5.1 (`claude-fable-5-1`) was released on September 1, 2026, and its retirement comes no sooner than September 1, 2027. A school year that ends in June 2027 therefore fits inside the commitment.

The wording sets an earliest possible date and does not announce a shutdown day. It makes no promise beyond September 1, 2027, so the following school year should not depend on the model staying. Since Claude Fable 5.1 is already "Active (legacy)", the developer can use the summer break to test Claude Fable 5.2, the current Fable model.